**Q: I exported `ANTHROPIC_API_KEY` and the terminal picks it up. Claude Desktop should use it too, right?**

No. `ANTHROPIC_API_KEY`, `ANTHROPIC_AUTH_TOKEN`, and the `apiKeyHelper` setting (a shell script that returns an API key) apply to the Claude Code CLI and to the surfaces that wrap it, including the VS Code extension, the Agent SDK, and GitHub Actions.

Claude Desktop and cloud sessions neither read those two environment variables nor call the helper. They authenticate with OAuth. The exception is a desktop session running a third-party inference configuration, which authenticates with the credential belonging to that configuration.